**From `ENG-123` to a UUID before a Linear mutation**

A user may refer to a Linear issue as `ENG-123` or to a team as `ENG`, but neither string can go into a mutation's `issueId` or `teamId` input. The UUID has to be fetched beforehand. Human-readable identifiers are accepted by `issue(id:)` and `team(id:)` as a convenience, as in `issue(id: "ENG-123")`. The rule that Linear GraphQL mutations always want UUIDs is stated in the reference of the `linear-api` skill in Anthropic's claude-tag-plugins repository.